"Can I just point it at our Google bucket?" asks the lone engineer at a wedding planning app. The company is shifting its infrastructure to Google Cloud, and one Amazon S3 bucket still receives data from its Claude Platform workspace.

That bucket is customer-owned storage for Enterprise Frontier Safeguards (EFS), a beta feature. The self-serve steps for changing buckets, which are to create and connect a new bucket and then select it in each workspace, cover a move to another S3 bucket. Going from Amazon S3 to a Google Cloud Storage bucket is handled differently: the engineer has to talk to the company's Anthropic account team, because Anthropic limits the number of buckets.

The S3 bucket should not be torn down during the wider migration. It stays, along with Anthropic's access to it, until everything in it is past the retention period and it is no longer listed under **Storage destinations**.